`CallError::Decode` is the error that the Anthropic Rust SDK (beta) returns when a response doesn't match its type. The response can still be examined: `error.unvalidated::<Message>()` returns an `Option`, and the value inside allows reading the response one field at a time. In the example, `message.id()?` reads the ID that way.

```rust
match client.messages().create(params).await {
    Ok(message) => println!("{}", message.id),
    Err(CallError::Decode(error)) => {
        eprintln!("{error}");
        if let Some(message) = error.unvalidated::<Message>() {
            println!("{}", message.id()?);
        }
    }
    Err(error) => return Err(error.into()),
}
```